A city-council watchdog site wants to feed Claude years of meeting transcripts and get back one long, detailed timeline. The developer has started writing a chunker that slices the archive into small pieces and a stitcher that joins short replies, and he needs real limits to size them against.

Claude Fable 5.2 and Claude Mythos 5.2 come with a 1M token context window by default. Each request can produce up to 128k output tokens.

These are two separate figures, and he checks his job against each. If the transcripts fit comfortably in the 1M token window, they can go in a single Messages API request with no chunker. If the timeline would run past 128k tokens, he has to produce it across more than one request, because the output ceiling applies to each request.